**Why does the subpoena-triage skill warn non-lawyers before they respond to a subpoena? What could go wrong?**

The warning in the subpoena-triage skill, from the litigation-legal plugin of Anthropic's claude-for-legal repository, names three legal risks. In its words: "missing a deadline risks contempt, over-producing waives privilege, under-producing risks sanctions." So a response can fail by being late, by handing over too much, or by handing over too little. The skill tells Claude to show this warning to users whose configured role is Non-lawyer before any substantive response to the issuing party or court, followed by the question of whether they have reviewed the matter with an attorney.